Courses taken on a personal Claude account can end up under an employer's organization if both sign-ins share one email address. In Claude Academy, Anthropic's learning site, the learner first signs in with the organization and then moves the courses from either the Your learning page or the individual course page. When the two accounts use different emails, Claude Academy offers no way to move the courses across.